**Q: I assumed I'd build an advisor as its own agent and reference its ID, like a subagent. Is that how it works in Claude Managed Agents?**

Not quite. An advisor is a model that the agent consults for guidance while doing the work itself, so the setting has no list of agents. You name a model instead, inside the same `multiagent` block that holds `workflows` and `subagents`:

```json
{
  "multiagent": {
    "type": "multiagent_20261001",
    "advisor": { "type": "enabled", "model": "claude-opus-5-6" }
  }
}
```

Whenever you send an enabled `advisor`, updates included, it must carry `model`. The setting is disabled unless you turn it on. Managed Agents is in beta (header `managed-agents-2026-04-01`), and advisor models aren't available on Amazon Bedrock.